Merchkit's listing in the Claude marketplace describes how its write tools, the tools that change catalog data, behave before a change is made. According to the listing, every write tool previews the exact change before it applies, and nothing is written until the user confirms. The statement appears under the heading "Built for safe agent operation."